**Q: How should a Claude for Manufacturing skill describe a lookup it ran, for instance when looking for connectors?**

By naming the call that actually ran. The plugin's `command-center.md` rules give the example "I searched the public MCP registry," which is correct when that is the search the skill performed. The skill should not say "I checked your connector directory" or "three connectors are installed on this account" unless the account's own listing was queried in that run. Reporting a search of one place as a check of another is a false statement about the user's own systems, and it is the kind of statement that users act on.